A server API key belongs to the API side of a self-hosted Claude Managed Agents server, and the server's browser console rejects it as a way to sign in. People enter the console only through their identity provider, by clicking **Continue with SSO**. The key also affects visibility: an agent or session created with it, the quickstart's for example, shows up for administrators and nobody else.